AI strategy, technology modernization, and AI-enabled operations make up the range of client engagements that two firms said they would take on together in an announcement dated August 25, 2026. Those firms are Anthropic and Bain & Company. The list appeared when Bain joined the Claude Partner Network as a Global Premier partner and the two companies made their global partnership public.